`ExpiresAt` is the field of Claude Files API file metadata in the Anthropic Go SDK that reports a file's expiry time. For a file that has no expiry, it holds the zero value of `time.Time`. The field appears on the metadata returned by `client.Files.Upload`, which is called with no beta header on SDK 1.65.0 or later.